Returning a brand-new `ClientOptions` from a modifier does not wipe out how a copied C# client authenticates to the Claude API. As long as the modifier passes no credential, the Anthropic C# SDK v13 gives the copy the original client's credential, its `BaseUrl` and its `ExtraHeaders`. The method that makes the copy and follows this rule is `WithOptions`.